An astronomy club's observing planner, written in Python, was wired to the Claude API last weekend. Its author wants a short script that tells him whether repeated prompts hit the prompt cache before members start using it.

That script is a cache probe. Below, `build_typical_request` and `send_and_get_usage` stand for the planner's own helpers; the second returns a response's usage values as a dictionary.

```python
import sys
from planner import build_typical_request, send_and_get_usage

METERS = ("input_tokens", "cache_creation_input_tokens",
          "cache_read_input_tokens", "output_tokens")

request = build_typical_request()  # built once, sent twice
first = send_and_get_usage(request)
second = send_and_get_usage(request)

for label, usage in (("first", first), ("second", second)):
    print(label, {m: usage[m] for m in METERS})

if second["cache_read_input_tokens"] == 0:
    sys.exit(1)
```

The request must be representative and go out byte-identical both times. Every run spends real tokens and may execute the project's tools, so a request whose tools change state belongs in a scratch environment.